**Q: We've got a real mix at the office: old Intel Macs, Apple Silicon Macs, and a few ARM Windows laptops. How many different installers of the Claude desktop app do I have to hand out so everyone can use Claude Code?**

Three at most for that mix. The macOS download of the Claude desktop app is a universal build, so one installer serves both Intel and Apple Silicon Macs. The standard Windows download covers x64 processors, and it also covers ARM64 processors on Windows 11. The exception is a machine with an ARM64 processor that runs Windows 10, which needs the separate ARM64 installer. Check the Windows version on each ARM laptop: if they all run Windows 11, two installers are enough.